**Troubleshooting: common snags and where AI Fluency for Scientists (beta) addresses them**

Each entry pairs a problem with the part of this Claude Academy course for life scientists that deals with it.

**The AI's answers are generic.** AIs tend to respond this way when they lack context about your work. "Give AI the context and goals it needs" shows what an AI has to know to be helpful and how to make that context persist from one session to the next. You come away with an AI that knows your research, methods and goals, and with five experiments to try.

**The request was clear, but the result was still weak.** How you work with an AI shapes the outcome as much as what you ask for. "Build good habits for working with AI" teaches seven habits that hold for any task and any AI tool. They improve results while the thinking and the decisions remain with you.

**A new model was released, and its scores don't show whether it helps you.** Models arrive often, and public scores say little about your own work. "Set benchmarks for the progress that matters to you" has you build a repeatable benchmark of your own, so a few minutes reveal whether the new model is better at your tasks. You also decide in advance what you will do when it is.

**You are about to sign out or switch browsers.** In the lesson "Come up with starting use cases for AI", you read Claude's advice and then write two lines: what you want AI to help with, and what you will keep. The lines are saved in the lesson, but keep your own copy for exactly these cases, because you use them later to choose experiments.